The `quote-build` skill in Anthropic's Claude for Manufacturing plugin includes the rule "Name what was checked and what was not." It applies to the load check, which compares a job's work with what the shop has already committed. If the check looked at machine hours but could not see labour availability, Claude should say so. The skill calls this the difference between a caveat the estimator can weigh and a promise they cannot.